About 730 git repositories directly inside a writable working directory are enough to exhaust bubblewrap's limit of 9000 arguments on Linux. Each one costs four mounts, covering its hooks, its config and the two directories above those. The settings hold no list of these entries, but the wrap-time error states how many of the arguments they account for. Fewer are generated when the command starts from a directory holding fewer repositories or when `allowWrite` covers fewer; a smaller `mandatoryDenySearchDepth` comes at the price of unprotected deeper repositories. The mounts come from the automatic write blocks that Anthropic Sandbox Runtime (srt) calls mandatory deny paths.